To check whether an OAuth app in the Claude Console is fully configured to bill customers for Claude usage, look for five outcomes. The developer has settled whether to receive refresh tokens. A default workspace is chosen. An operator service account, a non-human account that bills linked customers, is selected. Client authentication is configured, and a client ID exists. With all five in place, setup for Linked billing (beta) is finished.